**Trying to get a feel for mid-conversation system messages. What sort of instructions are they good for?**

These are `"role": "system"` entries appended to `messages` in the Messages API, on supported models such as `claude-opus-5-6`. Two kinds of instruction fit well.

One is a policy or persona change in the middle of a session. After dozens of cached turns, an agent may need a new rule:

```json
{"role": "system", "content": "From now on, write all SQL as parameterized queries."}
```

Placing that rule in the top-level `system` field would reprocess the whole history.

The other is per-turn context that needs system-level weight but changes too often to sit in the cached prefix. A freshness note, a session deadline and a change in tool availability are typical cases.